A puzzle-hunt companion app collapses its "Claude is reasoning" box as soon as a blank piece of reasoning text arrives, on the assumption that nothing will follow. Players sometimes miss text that came a moment later. The developer also suspects the network, because tiny fragments alternate with whole paragraphs.

Both patterns are normal in a Claude API stream. Reasoning text arrives in `thinking_delta` events, and an empty one can occur in a thinking block that also carries text:

```sse
event: content_block_delta
data: {"type":"content_block_delta","index":0,"delta":{"type":"thinking_delta","thinking":""}}
```

Such an event doesn't mean that the block is empty. The app should keep appending deltas and judge emptiness only after the block's `content_block_stop` event. The uneven sizes need no fix either: the stream processes content in batches, so large chunks can arrive between smaller ones.